**Q: Any real numbers on how much Claude's memory tool saves?**

The Claude Cookbook context engineering tutorial (March 20, 2026) ran one follow-up task twice: a synthesis of eight model organisms for aging research. One run had the earlier session's notes on four organisms in `/memories`, and the other started with an empty directory.

| Run | File reads | Memory operations | Peak context (tokens) |
|---|---|---|---|
| Empty `/memories` | 8 | 2 | 333,977 |
| With saved notes | 4 | 3 | 172,623 |

The saved notes removed four file reads at the cost of one extra memory operation. These figures come from a single pair of runs with the `memory_20250818` tool, and they reflect comprehensive notes. With sparse notes, the follow-up would fall back to re-reading documents.